A logistics dashboard already lets Claude run code, with the tool type `code_execution_20250825` set in its Messages API requests. The team now wants downloadable shipment reports as PDFs and wonders whether the tool version has to change first, since the examples they have seen use `code_execution_20260521`.

It does not. PDF generation is available as a pre-built Agent Skill, a package of expertise named in `container.skills`. Skills require the code execution tool, and any current version of that tool satisfies the requirement. Both `code_execution_20260521` and `code_execution_20250825` work. The version is chosen through the tool's `type`, so the team can keep its setting and add the Skill. These are the relevant Python SDK arguments to `client.messages.create`:

```python
container={
    "skills": [{"type": "anthropic", "skill_id": "pdf", "version": "latest"}]
},
tools=[{"type": "code_execution_20250825", "name": "code_execution"}],
```